A reporting developer at an asset manager produces performance summaries that follow one standard layout, but the date range and currency change from client to client. He needs instructions for Claude that keep the layout steady while letting those settings vary.

Medium freedom is the level that the skill-creator skill in Anthropic's financial-services repository recommends for this kind of task. That guide, about building skills (self-contained packages that extend Claude's capabilities), says medium freedom takes the form of pseudocode or scripts with parameters. It applies when a preferred pattern exists, when some variation is acceptable, or when configuration affects behavior. His standard layout is the preferred pattern, and the date range and currency are the configuration. He would write the steps as pseudocode or as a script whose parameters carry those settings, sitting between free-form text instructions and a fixed script.